Creators can bring several worries to the question of AI. One feels authenticity anxiety, another fears dependence, and a third worries about settling for good enough. Slop fatigue and guilt by association together form a fourth pattern, and the fifth is the thought "What I do is worthless." Helping creators navigate these five concerns is what the Claude Academy course "AI Fluency for Creative Work" is designed to do, and being able to name them is a goal of its first lesson.